Amazon Bedrock works with the AWS services that developers are already familiar with. Using those services, developers can securely integrate generative AI capabilities into their applications and deploy them. Amazon Bedrock is a fully managed, serverless service, and the foundation models it makes available for such applications include Anthropic's Claude models along with models from other leading AI companies.